Marketing copy is checked for claims needing work by `/product-legal:marketing-claims-review` in Claude for Legal. A complete launch review, measured against framework and calibration, comes from `/product-legal:launch-review`, while quick questions get a fast answer from `/product-legal:is-this-a-problem`. Calibration is learned, and the launch tracker connected, during `/product-legal:cold-start-interview`. These commands belong to Anthropic's product-legal plugin, whose results a lawyer reviews and verifies.